**Skipped admin consent when setting up the remote Microsoft 365 connector**

Setup of Anthropic's remote Microsoft 365 connector for Claude Desktop on 3P depends on administrator consent in Microsoft Entra. One such step has a tenant administrator consent to Anthropic's multi-tenant connector app once for the whole organization. If a required consent step was missed or never finished, sign-in fails until an administrator goes back and completes it. Tenant-wide consent to the connector app covers every permission it requests, write scopes included, which matters for organizations that want read-only use. The error that signals missing consent is `AADSTS65001`, admin consent required.